**Why a package-managed install falls behind**

An iOS developer named Keiko manages her tools with Homebrew. Some time ago she added her AI coding assistant that way, and now a teammate's copy reports a newer version than hers. She had assumed that it kept itself current.

Claude Code can be installed with Homebrew:

```bash
brew install --cask claude-code
```

Homebrew installations of Claude Code do not auto-update, though. To get the latest features and security fixes, Keiko has to upgrade by hand, using the name of the cask (the Homebrew package) that she installed. For the `claude-code` cask:

```bash
brew upgrade claude-code
```

For the `claude-code@latest` cask:

```bash
brew upgrade claude-code@latest
```

If she would rather not run upgrades herself, the recommended native install of Claude Code updates automatically in the background.